**A labmate told me the bio-research plugin from Anthropic can connect to something for making scientific figures. Is that true?**

Your labmate is correct. The plugin's `start` skill sorts its MCP servers, the integrations with data sources and tools, into three groups, and the one named "Visualization & AI" has two entries. One is a scientific illustration tool, written as the placeholder `~~scientific illustration`, which creates scientific figures and diagrams. The other is an AI research platform for biology, written as `~~AI research platform`, covering histopathology and drug discovery. Whether either one works for you depends on your setup, and the `start` skill has Claude report which servers are connected and which are not yet set up.